Marta moved from the terminal to the VS Code extension, and now her approval alert from Claude Code goes off while she is typing. In the terminal, typing used to hold it back.

The difference lies in how the session is hosted. Claude Desktop and the VS Code extension have Claude Code send permission requests to the Agent SDK's `canUseTool` callback. In such sessions, the `permission_prompt` type of the `Notification` hook fires about six seconds after Claude asks for permission, and typing does not defer it. If Marta answers sooner, or a `PermissionRequest` hook answers for her, Claude Code doesn't run `permission_prompt` at all.

To silence it in these sessions, she sets `CLAUDE_CODE_DISABLE_PERMISSION_PROMPT_NOTIFY_HOOKS` to `1`. A colleague on an older build may never have heard the alert there, because before v2.1.233 `permission_prompt` didn't fire in these sessions.